The chief of staff at a mid-sized retailer is collecting AI proposals from several departments. Engineering, the help desk, and the finance office have all sent one, and she wants to see which of them match the kinds of work that Anthropic highlights for its models on Google's cloud.

Anthropic's Claude on Google Cloud page names four use cases: AI agents, coding, customer support, and financial analysis. Each comes with a short description and a "Learn more" link. Claude on Google Cloud is the offering that runs Anthropic's Claude models with Google Cloud's infrastructure, governance, and scaling. Sorting her proposals against the list, she can place engineering's under coding, the help desk's under customer support, and the finance office's under financial analysis. The remaining named use case is AI agents.